A Claude account in an Enterprise Admin Console deployment of Claude Desktop has two jobs: it lets the user sign in, and it lets the user receive the settings that administrators saved. Users are provisioned the account for nothing else. The app never sends the account's credentials or tokens to the organization's inference provider, which is the service that receives prompts. In the other direction, tokens from a user's sign-in to that provider aren't held by Anthropic.